Requests are piling up for a product manager at a small translation startup: customers want the tool connected to the systems where they already track projects and move data. With few engineers, she wonders whether these connections deserve priority. Anthropic's "The Founder's Playbook: Building an AI-Native Startup" argues in its Scale stage chapter that the more integrations a startup offers, the more surface area a customer has to construct workflows that rely on its product. Such workflows contribute to workflow lock-in, which makes a product harder to leave. For the engineering itself, the guide says Claude Code helps quickly spin up native integrations with the data pipelines, project management tools and other systems that the startup's target users depend on. Those systems are the ones for her team to connect to.